**We're adding a "back to main meeting" button to our Zoom Windows Meeting SDK app. A participant can always walk out of a breakout room whenever they like, so I can just call leave, right?**

Not always. The host can disable returning to the main session. Leaving is done with `LeaveBo()` on `IBOAttendee`, the Attendee role interface that regular participants hold, but the Zoom plugin's breakout rooms example first calls `IsCanReturnMainSession()`. When that returns false, the example logs an error and skips the leave call:

```cpp
void LeaveBreakoutRoom(IBOAttendee* attendee) {
    if (!attendee) return;

    if (!attendee->IsCanReturnMainSession()) {
        std::cerr << "[BO] Cannot return to main session (disabled by host)" << std::endl;
        return;
    }

    bool success = attendee->LeaveBo();
    std::cout << "[BO] Leave room: " << (success ? "OK" : "FAILED") << std::endl;
}
```